A Zoom App that must authorize users across different Zoom client versions can pick its OAuth flow at runtime. Web redirect OAuth serves as the fallback; in the example from the Zoom plugin's zoom-apps-sdk migration guide, it is a redirect to `/install`. In-Client OAuth is used instead whenever the client reports support for the `authorize` API through `getSupportedJsApis()`, and the app then calls `zoomSdk.authorize`.

```javascript
const { supportedApis } = await zoomSdk.getSupportedJsApis();

if (supportedApis.includes('authorize')) {
  // Safe to use In-Client OAuth
  await zoomSdk.authorize({...});
} else {
  // Fall back to web redirect OAuth
  window.location.href = '/install';
}
```